**A colon in a server name**

Labeling an MCP server by host and port, as in `localhost:8080`, puts a colon in its name, and Claude Opus 5.6 answers with a 400 error. Acceptance on Claude Opus 5.5 is no guarantee for other unusual names either, so try each one against the API and rename whatever is rejected. The names known to carry over untouched with the MCP connector are short ones built only from ASCII letters, digits, hyphens, and underscores.